You have a half-finished script open on your laptop and want it to send Claude a message under your own name. For code on your own computer, the Claude API method that fits is CLI sign-in. Get the `ant` CLI onto the machine first, and then run:

```bash
ant auth login
```

From then on the API treats you as the caller. That access covers one workspace of your Claude Console organization.